**Q: Surely the `ant__` naming rule only hits new tools? Our Claude Managed Agents agent already has an `ant__` custom tool saved, so I expected it to keep working.**

Stored tools are affected too. Custom tools, the ones your application executes, can't have names that start with `ant__`, and an agent that already stores one is restricted in two ways. It accepts only an update that sends `tools` without that tool, and a new session that would run with such a tool is refused with a 400.

The fix is to update the agent with a `tools` array that leaves out the `ant__` entry. Updates replace `tools`, so resend everything you want to keep, including each custom tool's `permission_policy`, which otherwise silently resets to the default.